"I can see that the design channel is expensive, but who in it is driving that?" A studio manager at a game company has the Claude Tag dashboard open and keeps looking for a list of names.

She won't find one there. The analytics page for Claude Tag (Claude's usage in Slack), at `claude.ai/analytics/claude-tag`, breaks spend down by channel and by kind of work. It does not break it down by user. Per-person figures come from the cost endpoint of the Usage and Cost Analytics API, `GET /v1/organizations/analytics/cost`, grouped by `claude_tag_user_id`. That endpoint is in beta and is open to organizations on a Claude Enterprise plan. Calling it takes an API key with the `read:analytics` scope, which only the organization's primary owner can create.